"Is it generally available anywhere?" asks the founder of a sports-league scheduling product. She has promised clubs a choice over who holds their safety data and hopes that switching clouds will get her a version that is past beta.

Switching will not change the status. The feature is Enterprise Frontier Safeguards (EFS), which lets eligible customers use supported Claude models with safety data in a bucket that the vendor or the customer holds. For customer traffic it is in beta on all five platforms that list support:

- Claude API
- Claude Models on Google Cloud (Anthropic managed)
- Claude Models on Google Cloud (Google managed)
- Amazon Bedrock (bedrock-runtime)
- Claude Platform on AWS

Each of the five names one API, the Messages API, so her integration should be built on it. What differs between platforms is the set of supported models. Her company also needs Anthropic's approval to offer EFS.